**Briefing: why the Zoom plugin splits a macOS Meeting SDK app into four layers**

*Background.* The anthropics/knowledge-work-plugins repository on GitHub contains a partner-built Zoom plugin for Claude. According to its README, the plugin helps choose the right Zoom surface, shape implementations, debug failures and route into the right Zoom references. Its slash workflows are implemented as skills under `skills/`, and one of them, `/build-zoom-meeting-app`, is for building an embedded or managed Zoom meeting flow. The macOS architecture guide for the Meeting SDK lives at `partner-built/zoom-plugin/skills/meeting-sdk/macos/concepts/architecture.md`.

*The stated rationale.* The guide names three benefits of its layered design:

1. Security logic is isolated from the desktop client.
2. The ordering of controllers and delegates is made explicit.
3. Regressions from upgrades have a smaller blast radius.

*The layers that the rationale refers to.* Four layers make up the model:

- A backend signing/token service.
- An SDK service/controller layer, made of the `ZoomSDK` class plus service delegates.
- A meeting coordinator, which is the join/start state machine.
- An app shell, which is the integration layer for AppKit/Swift UI.

The guide itself lists them in the opposite order, beginning with the app shell and ending with the backend service.

*For design review.* A macOS design follows this model when UI integration, the join/start state machine, the `ZoomSDK` class with its service delegates, and signing and tokens each occupy a layer of their own, with the last of these on the backend.